**When a Claude API request gets refused, all I log in Java is the stop reason. Can I get anything more specific?**

There is a structured object for that. In the Claude Java SDK, when `response.stopReason()` equals `Optional.of(StopReason.REFUSAL)`, the response also includes `stopDetails()`, which offers a category and an explanation for the refusal.

```java
response.stopDetails().ifPresent(details -> {
    details.category().ifPresent(category -> System.out.println("Category: " + category));
    details.explanation().ifPresent(explanation -> System.out.println("Explanation: " + explanation));
});
```

Expect Optionals at two levels. You unwrap `stopDetails()` itself with `.ifPresent(...)`, and inside it `details.category()` and `details.explanation()` are each an Optional that needs its own unwrapping. Since `stopReason()` is also an Optional, compare it with `Optional.of(StopReason.REFUSAL)` and not with the bare constant.